The code-modernization plugin for Claude Code, available in Anthropic's `claude-plugins-official` marketplace, has three build commands, and the plan it writes recommends one of them. `modernize-uplift` moves the same technology to a newer version. `modernize-transform` moves to a new technology one module at a time while the old system keeps running. `modernize-reimagine` rebuilds the system on a new architecture. In each, `<name>` is the short label chosen for the project.

```
modernize-uplift <name> [source-version] [target-version]
modernize-transform <name> [module] [target-stack]
modernize-reimagine <name> [target-vision]
```